AWS's `ConflictException`, when it comes back from `aws bedrock put-project-data-retention-storage`, says that AWS hasn't yet received Anthropic's approval. That command saves an end customer's bucket and key on their Amazon Bedrock project, one of the onboarding steps for Enterprise Frontier Safeguards (EFS). A platform, which is a company serving Claude to its own customers, resolves the error by letting a few minutes pass and running the command again.